A research coordinator at a think tank cannot find the Claude project her group used last quarter. She asks the administrator whether it was put away or removed for good.

Claude's Compliance API feed distinguishes those outcomes. It records a project's lifecycle with three activity types: `claude_project_created` when a project is made, `claude_project_archived` when it is archived, and `claude_project_deleted` when it is deleted. The administrator can request the last two:

```
GET /v1/compliance/activities?activity_types[]=claude_project_archived&activity_types[]=claude_project_deleted
```

All three types include `claude_project_id`, the tagged ID of the project, such as `"claude_proj_01HX..."`. Matching that ID across activities lets the administrator line up one project's creation with its later archiving or deletion, and `actor` shows who took each step.